`user_location` and the domain lists of the Claude Managed Agents web tools can be rejected for provider-dependent reasons at the same time as the format checks. There are three such rejections: a domain that Anthropic's crawler may not access, a `user_location.country` that is unsupported (the message ends `not a country the search provider supports`), and a `timezone` that is not a valid IANA name.

```json
{
  "type": "web_search",
  "name": "web_search",
  "enabled": true,
  "user_location": { "type": "approximate", "country": "US", "timezone": "America/Los_Angeles" }
}
```